**Q: So Claude always stops and waits for my sign-off before doing anything, no setup needed?**

Not quite. Anthropic's Claude product overview ties that behavior to a setting: you turn on permissions settings so that Claude shows its plan and waits for your approval. The overview adds that you can redirect or stop Claude at any time. Access controls are listed separately. Claude is designed to work in the folders and tools you allow, and by default it asks before permanently deleting files. The two safeguards therefore start differently: confirmation before permanent deletion is the default, while plan approval is something you switch on.